Jack Stettner, CTO and sole engineer at the YC W25 startup Ambral, develops features in three phases: research and planning with Opus 4.1, then implementation with Sonnet 4.5. In Anthropic's November 17, 2025 article on three YC startups building with Claude Code, this workflow is described as having prevailed over the others he tried, with influence from Dexter Horthy's work at HumanLayer. Stettner explained his choice this way: "I tried every coding tool, and I experimented with basically every model. I just think Anthropic's models are the best at tool use right now, and that translates to code."